**`permissions.allow` and `additionalDirectories` in an untrusted project (Claude Code)**

The `permissions.allow` rules and `additionalDirectories` entries in a project's `.claude/settings.json` grant capability, so Claude Code holds them back until that folder is trusted. If you trusted only a parent folder and start an interactive terminal session in the subfolder outside git, the workspace trust dialog shows up again, and the entries apply after you accept it. A `claude -p` or SDK session in a never-trusted folder leaves them unused and writes a `this workspace has not been trusted` warning to stderr.